# Timeline: one company's application from link to approval

A logistics firm uses Claude inside a vendor's customer support tool. The vendor has asked it to apply for Enterprise Frontier Safeguards (EFS), which is in beta and which this vendor supports.

**Before the link is opened.** The firm has three Claude organizations but submits a single application, because a company applies once as a whole. Its staff settle which organization will apply before anyone opens the vendor's link. The applicant is an Organization Admin with a work email address on the firm's domain.

**Application day.** The link leads to the Verification Portal, Anthropic's site for program applications. The admin signs in to the chosen organization. (Had the firm owned none, she would have created one as **Company or organization**.) Clicking **Link profile** connects the organization to her user profile at the vendor. Among the offered programs she opens **Enterprise Frontier Safeguards** and works through the prompts, answering **From a platform's link** when the form asks how she is applying.

**The review period.** Anthropic's review can last several weeks. The admin revisits the application's page, which states when a decision is expected and flags any item she has to answer or try again. Since the firm wants EFS, its teams start on the program requirements now, because meeting them can take time.

**The decision.** Anthropic sends the outcome by email, and the page determines the next move. Here it shows **Approved** together with **Finish setup**, so the firm goes on to the setup stage. At that stage a company follows the part that fits its need: getting the data retention exemption or turning on EFS.